**Q: How do I draw that little colored strip beside each heading on a strip profile slide? Is it optional?**

It is called an accent bar, and the fsi-strip-profile skill (investment-banking plugin, Anthropic's anthropics/financial-services repository) requires one to the left of every quadrant header, in the company's brand color. In PptxGenJS it is a narrow rectangle, 0.08 inches wide and 0.25 inches tall in the skill's example, with the 14pt bold header text starting at x=0.45:

```javascript
slide.addShape(pptx.shapes.RECTANGLE, {
  x: 0.3, y: 0.6, w: 0.08, h: 0.25,
  fill: { color: 'E31937' }  // Use company brand color
});
slide.addText('Company Overview', {
  x: 0.45, y: 0.6, w: 4.5, h: 0.3, fontSize: 14, bold: true, fontFace: 'Arial'
});
```

The hex value `E31937` is the example's color and should be replaced with the profiled company's own.